# True or false: four claims about Claude Code CLI flags

**Claim 1: "`claude --tools "default"` includes `Glob` and `Grep` everywhere."**
False. `--tools` restricts Claude's built-in tools, and on macOS, Linux, and WSL the default set leaves out both `Glob` and `Grep`. Task-tracking tools need an explicit opt-in, which you give by naming them in `--tools`.

**Claim 2: "`--tmux` works without any other flag."**
False. It creates a tmux session for a git worktree (an isolated checkout), so `--worktree` or `-w` must accompany it, as in `claude -w feature-auth --tmux`. It prefers iTerm2 native panes when they are available, and `--tmux=classic` selects traditional tmux.

**Claim 3: "When inline text and a file are both appended to the system prompt, the file comes first whatever the flag order."**
True, on Claude Code v2.1.283 or later, where the two flags can be used together. Take this command:

```bash
claude -p --append-system-prompt-file ./style.md --append-system-prompt "Always reply in French" "Summarize README.md"
```

Claude gets the default system prompt, then what `style.md` contains, then a blank line, and finally `Always reply in French`. Moving `--append-system-prompt` ahead of `--append-system-prompt-file` produces the same sequence.

**Claim 4: "`__SYSTEM_PROMPT_DYNAMIC_BOUNDARY__` can sit in the middle of a sentence."**
False. The marker belongs on a line containing nothing else. It is used in a replacement system prompt, one passed with `--system-prompt` or `--system-prompt-file`, that mixes instructions which never change between runs with context which does. Placed between the two, it gives the instructions above it their own cache breakpoint. The minimum version is Claude Code v2.1.275, rising to v2.1.334 for some setups.